On her first Monday with access to a new tool, Lena, an event planner, wants to hand over a vendor comparison before lunch. She is unsure whether she has to prepare anything first or can simply start typing her request.

With Claude Cowork, where a person briefs Claude on a task and returns to results for review, three setup steps come before the first task:

1. Open Claude.
2. Run the guided setup.
3. Point Cowork at where the work lives.

For Lena, the third step means directing Cowork to the place that holds her vendor quotes and planning notes. After those three steps are complete, she can brief Claude on the comparison and step away. "Get started in Claude Cowork in three steps" walks through this sequence.